**Removing a skill version with AWS credentials**

With an AWS access key pair, a session token, a region and a workspace ID, curl can delete one version of a skill using a SigV4-signed request. The key pair goes in `--user`, the token in `x-amz-security-token`, and the workspace in `anthropic-workspace-id`:

```bash
curl https://aws-external-anthropic.$AWS_REGION.api.aws/v1/skills/$SKILL_ID/versions/$VERSION \
    -X DELETE \
    -H 'anthropic-version: 2026-10-21' \
    --aws-sigv4 "aws:amz:$AWS_REGION:aws-external-anthropic" \
    --user "$AWS_ACCESS_KEY_ID:$AWS_SECRET_ACCESS_KEY" \
    -H "x-amz-security-token: $AWS_SESSION_TOKEN" \
    -H "anthropic-workspace-id: $ANTHROPIC_AWS_WORKSPACE_ID"
```

That is the Claude Platform on AWS form of Delete Skill Version, an endpoint in the beta Claude API reference.